If Claude Desktop on third-party (3P) opens as usual and picks up its managed configuration, yet chats, tasks, and Code sessions fail to start, one cause to check is endpoint security software. Binary-authorization and EDR products such as Microsoft Defender ASR, Santa, or CrowdStrike Falcon can carry deny rules based on file paths. Those rules may prevent the launch of the signed binary that runs this work for the app, which is known as the agent helper.